An engineering manager, Lucía, wants to know how much of her team's Claude Code activity runs with permission checks bypassed and how much runs with manual approval. So far she has relied on a survey, which few people answered.

Her OpenTelemetry data holds the answer per tool call. On Claude Code v2.1.301 or later, the `claude_code.tool_decision` event carries `permission_mode`, the permission mode that was active when that call's permission check began. Its value is one of `"default"`, `"plan"`, `"acceptEdits"`, `"bypassPermissions"`, `"dontAsk"`, or `"auto"`.

Two details affect how Lucía reads the numbers. Manual mode has no value of its own and appears as `"default"`. A call made by a subagent reports the subagent's permission mode, which can differ from the session's, so a single session may show more than one value.